"Always allow" and "Blocked" are two of the three connector permission levels on Claude Enterprise custom roles; the third is "Always ask." With "Always allow," every tool on the connector is available, and members can set their own approval to "Always allow" to skip the confirmation on each call. With "Blocked," the connector or tool is hidden, so Claude can neither see it nor call it. The organization-wide tool policy still caps what a role grants.